**Policies that an Inference hooks transcript cannot support**

A rule that needs to examine tool definitions, the system prompt, or Claude's hidden reasoning has nothing to work with in Claude Enterprise Inference hooks, because that material is never placed in the transcript. Raw file bytes are excluded from it too; they can appear in a file frame and in no other frame. What an AI security server can evaluate in the transcript is earlier turns, message text, text extracted from attachments, and tool calls and results, ending at the current model call.